**How an MCP server signals that a request will run asynchronously**

A server that does not answer a `tools/call` right away can reply with a task handle in place of the usual `CallToolResult`. The reply has `resultType: "task"` and combines the fields of `Result` with those of `Task`. This response type is called `CreateTaskResult`, declared as `type CreateTaskResult = Result & Task`. It is allowed only when the client declared the `io.modelcontextprotocol/tasks` extension on that request. The design is from the Model Context Protocol (MCP) Tasks Extension proposal SEP-2663 (created 2026-04-27, Final), which does not show changes made after finalization.